**A command-line flag is the only way to enable Claude Code's screen reader mode, right?**

No, the flag is one of three options. Claude Code's screen reader mode, an opt-in mode that renders the CLI interface as plain text for screen reader users, can be turned on in any of these ways:

1. Run Claude Code with the command-line flag: `claude --ax-screen-reader`.
2. Set the environment variable `CLAUDE_AX_SCREEN_READER=1`.
3. Add `"axScreenReader": true` to your Claude Code settings.

Any one of the three is enough to turn the mode on, so you can choose between the flag, the variable and the setting.